**Was Cresta's Conductor built for customers from the start?**

No, it began as an internal tool. Conductor is Cresta's natural language agent builder, built on the Claude Agent SDK, and its first users were Cresta's own forward-deployed team. Working with it taught that team three things: which development tasks could become repeatable, where context mattered most, and what builders needed to inspect along the way. Conductor did well enough in that internal work that Cresta gained the confidence to offer the same capabilities to its customers and partners.